**I'm new to this. I heard Claude can join a group DM in Slack, but what do I actually do to get it in there and working?**

There are two steps to using Claude Tag in a Slack group DM. First, when you create the group DM, add Claude as one of the people in it. Second, mention @Claude along with your request. For instance, in a group DM with Mila and Claude, Theo could mention @Claude and ask for an offsite agenda, and Claude would reply with a draft. Anthropic described these steps on October 2, 2026, when Claude Tag was in beta on Team and Enterprise plans, and said that its docs cover access and settings.